**Reference: tools of the Migma plugin for Claude, grouped by job**

Migma is a plugin on the Claude marketplace for running email marketing from Claude. Every tool on its listing starts with the prefix `migma_`. The groups below sort the tools by the job their names point to.

**Campaigns and content.** A campaign can be created, cancelled or archived. Separate tools cover editing an email and adding to a knowledge base.

```
migma_create_campaign
migma_cancel_campaign
migma_archive_campaign
migma_edit_email
migma_add_knowledge_base
```

**Exports.** Two tools are named for file formats and three for email platforms.

```
migma_export_html
migma_export_pdf
migma_export_klaviyo
migma_export_mailchimp
migma_export_hubspot
```

**Audience.** Contacts have one tool for adding a single contact, two for imports and one for batch deletion by email. Segments and tags each come with a create tool and a delete tool.

```
migma_add_contact
migma_bulk_import_contacts
migma_create_contact_import
migma_batch_delete_contacts_by_email
migma_create_segment
migma_delete_segment
migma_create_tag
migma_delete_tag
```

**Domains and webhooks.** The domain tools cover checking availability, buying a domain, creating a managed domain and adding a DNS record. Webhooks follow the same create and delete pattern as segments and tags.

```
migma_check_domain_availability
migma_buy_domain
migma_create_managed_domain
migma_add_dns_record
migma_create_webhook
migma_delete_webhook
```